**What name and destination namespace should the Argo CD Application get for a Claude Enterprise MCP tunnel?**

Both follow the install's name, which comes from the step where you stored the tunnel's connect token. Name the Application after the install, and set its destination to the namespace that has that same name.

Check first that the Application doesn't already belong to a running tunnel stack, meaning the tunnel components deployed in your cluster. If you reuse such an Application, the new deployment replaces the running stack. An additional install therefore needs an Application of its own.